**Troubleshooting the cma-sandboxes Helm chart**

These entries cover the `cma-sandboxes` chart in the anthropics/anthropic-cli repository, which installs one environment's sandboxes into a Kubernetes namespace.

*The install is refused and `egress.clusterCIDRs` is empty.* The refusal is deliberate. The chart will not install with an empty `egress.clusterCIDRs` unless `egress.clusterIsPrivate` is true, and the check exists so that forgetting a setting never leaves the API endpoint reachable. Fill in `egress.clusterCIDRs`, or set `egress.clusterIsPrivate` to true if that describes your cluster.

*A key in the values file is rejected.* The chart ships `values.schema.json`, which refuses a misspelled key. Compare the key with the chart's `values.yaml`, where every setting is documented.

*On `gke`, `helm template` shows `v1alpha1` although the cluster serves `v1beta1`.* With `platform` set to `gke`, the SandboxTemplate and the SandboxWarmPool use `v1beta1` where the cluster serves it and fall back to `v1alpha1` otherwise. A plain `helm template` run therefore writes `v1alpha1`. Tell it about the newer version with `--api-versions`:

```sh
helm template cma oci://us-docker.pkg.dev/anthropic-public-registry/sandboxes/charts/cma-sandboxes --version <version> --namespace cma -f my-values.yaml --api-versions extensions.agents.x-k8s.io/v1beta1
```

Alternatively, name the version yourself in `gke.sandboxAPIVersion`.

*No object name starts with the release name.* Nothing is missing. Look for `cma-dispatcher` and `cma-sandbox`, which are fixed names. The chart leaves off a release prefix because the dispatcher's defaults, the certificate's name and the fetch container's URL all assume those names.